"I'm an admin in both places, so why can't I do this?" asks an engineer at a dental-lab ordering company on a Claude Team plan. He wants Anthropic to review the company's connector so that people adding it get the **Continue with Claude** dialog box.

The feature is sign-up from your connector, in the Signing in with Claude beta. Finding the connector in the Claude Console and requesting its review takes a single Claude account with two roles. In the Console organization, the account needs the Admin role, which he has. In the claude.ai organization that owns the listing, it needs a role that manages the listing, and the claude.ai Admin role can't manage listings. On a Team or Enterprise plan, the account should be an Owner or Primary owner. Building a custom role for him might not work.